A freelance developer named Tobias has inherited a client's Zoom integration that works in the morning and fails by lunch. He wants to know where to look first.

The zoom-oauth skill in the partner-built Zoom plugin (anthropics/knowledge-work-plugins) claims that 99% of Zoom OAuth issues stem from misunderstanding the token lifecycle, meaning how tokens expire, renew and get cancelled. It names three parts. Tokens expire after 1 hour in all flows. Refresh tokens rotate, so the app must save the new refresh token it receives. Revocation invalidates all tokens.

Tobias can test the client's code against each point: whether it expects a token to last longer than an hour, whether it stores the new refresh token after every refresh, and whether anything revoked the tokens. The skill's `concepts/token-lifecycle.md` file covers expiration, refresh and revocation, and the skill labels it the most common issue.